Every request from a museum's visitor assistant carries opening hours, floor plans, the descriptions of several thousand exhibits and this month's event calendar. The assistant runs on the Claude API, and its developer has watched replies slow down and the bill climb as curators add material. The newest exhibition text barely fits.

These symptoms follow from the design. When a Claude support chatbot has large amounts of static context (information that stays the same) and dynamic context (information that changes), including all of it in the prompt can lead to high costs, slower response times and reaching context window limits.

Retrieval Augmented Generation (RAG) can improve performance and efficiency in this scenario. With RAG, the application retrieves the information relevant to the current question and leaves the rest out of the prompt. A visitor asking about the fossil hall gets an answer built on the fossil hall material alone.